A Claude API response can come back without any text block. One cause is that thinking consumed the entire `max_tokens` budget. The field to check is `response.stop_reason`: if it is `'max_tokens'`, the fix is a larger `max_tokens` value. In Python, after the blocks of type `"text"` are collected into a list named `text_blocks`, this check surfaces the condition as an error:

```python
if not text_blocks:
    raise ValueError(
        f"No text block in response (stop_reason={response.stop_reason}); "
        "if stop_reason is 'max_tokens', raise max_tokens."
    )
```

The check belongs to `get_text(response)`, a helper in the Claude Cookbook guide "Summarization with Claude".